**The SSO and SCIM email attribute during an IdP switch**

The SSO and SCIM email attribute is the email address that an identity provider (IdP) supplies for each user for single sign-on (SSO) and for SCIM provisioning. When a Claude or Claude Console organization moves to a new IdP, this attribute must exactly match, for every user, the value used with the previous IdP. If the addresses don't match exactly, those users are provisioned with duplicate accounts. Check the match before beginning the migration.